Anthropic's nda-review skill, in the commercial-legal plugin, contrasts two ways of marking up an NDA. Wholesale clause replacement, it says, signals "we threw out your drafting." The skill calls this aggressive, noting that it forces the counterparty to re-read the whole clause and discards the parts of their drafting that were fine. Surgical redlines, such as striking a word, inserting a phrase or restructuring a subclause, signal "we have specific asks," and the skill describes them as faster to read, understand and accept.